Before hosting an MCP server, you can try HTTP on your own computer. You launch the server yourself with `python path/to/server.py`, keep it running, and wait for this line, which signals that it is ready:

```plaintext
INFO:     Uvicorn running on http://127.0.0.1:8000 (Press CTRL+C to quit)
```

In the MCP Python SDK, one added argument on the startup call is enough for this local test:

```python
if __name__ == "__main__":
    mcp.run(transport="streamable-http")
```